A developer looking for the `undo_edit` command in the Claude 4 release of the text editor tool will not find it. The command was removed on April 29, 2025, while the tool's other abilities for viewing, creating and editing files stayed in place. The same release renamed the tool to reflect its `str_replace`-based architecture. The version identifier for that Claude 4 release on the Claude API is `text_editor_20250429`.